**Design note: picking test models for refusal handling in a multi-cloud Claude app**

Our service calls the Messages API on several clouds, and we want one test matrix for classifier refusals. These are responses where a safety classifier declined the request and `stop_reason` is `refusal`. Model coverage varies by platform, so the matrix starts from the overlap.

**Common core.** Four models have classifier refusals in the Messages API on every listed cloud platform: Claude Opus 5.5, Claude Opus 5, Claude Sonnet 5.5 and Claude Haiku 5.5. That spans Amazon Bedrock, Amazon Bedrock (bedrock-runtime), Claude Platform on AWS, both Google Cloud platforms and both Microsoft Foundry hosting options.

**What narrows the core.** Microsoft Foundry (hosted on Azure) has the shortest list, with five models: Claude Opus 5.5, Claude Opus 5, Claude Sonnet 5.6, Claude Sonnet 5.5 and Claude Haiku 5.5. It carries no Claude Fable model, no Claude Mythos model and no Claude Opus 5.6, all of which the Anthropic-hosted Foundry option does list.

Claude Sonnet 5.6 then drops out because of Amazon Bedrock, the platform distinct from bedrock-runtime. Its eight models are Claude Fable 5.1, Claude Mythos 5.1, Claude Fable 5, Claude Mythos 5, Claude Opus 5.5, Claude Opus 5, Claude Sonnet 5.5 and Claude Haiku 5.5.

**Caveat for fallback tests.** Fallback resends a refused request to another model. On Claude Haiku 5.5, only client-side fallback and our own retry work, and a refusal has no fallback credit, so its fallback tests need their own expectations.